**After I choose my tunnel for an agent, what values does the form want?**

Two of them: **Subdomain** and **Path**. In the Claude Console, an agent gets a tunneled server, meaning a private MCP server reached through an MCP tunnel, from the **MCP servers** area. Click **MCP server** there, pick the tunnel, and complete both fields.

The MCP tunnels quickstart for Claude Platform (research preview) enters `echo` for **Subdomain** and `mcp` for **Path**. You can see both values in the sample server's address, `https://echo.<your-tunnel-domain>/mcp`, where `echo` comes before the tunnel domain and `mcp` comes after it. The `echo` value is also the route name in the quickstart's proxy config.